**How do I know I've actually fetched every permission on a Claude Enterprise custom role?**

Check `has_more`, and ignore the row count. The Admin API's list responses for roles and for role permissions contain `data`, `has_more` and `next_page`, and a final page ends with these values:

```json
{
  "has_more": false,
  "next_page": null
}
```

Counting rows misleads you on `GET /v1/organizations/rbac_roles/{rbac_role_id}/permissions`. Rows for features that aren't enabled for your organization are omitted, so a page can hold fewer entries than `limit` while `has_more` is still `true`. Keep paging until `has_more` is `false`. The endpoint needs a key with the `read:members` scope.